**Two security permissions that depend on both plan and role**

Among Claude's security and data controls for organizations, two carry a condition on the plan as well as on the role. The organization must be on the Enterprise plan, since Team doesn't include them. Of the built-in roles, the member must be an Owner or the Primary Owner, which rules out Admins and Users. These two permissions are requesting audit logs and managing data retention controls.